**Skills and a Single Pass-Through Connection: Zapier's Setup for Claude Cowork**

Claude Cowork gives Claude access to a user's local files and lets it complete tasks autonomously, bringing agentic capabilities to non-technical knowledge work. In a customer Q&A published by Anthropic, Joe Stych, Head of Product Marketing at Zapier, explained how his company organized its Cowork work around two core units, Skills and MCP tools.

Stych described the custom skills in his homepage workflow as reusable instructions that encode how his team writes and thinks about positioning. At the time of the interview, the skills Zapier was building included a PMM (product marketing) homepage concepting skill that covered voice, positioning and page structure, daily Slack summary workflows, and Jira triage skills.

For connections to outside systems, Stych said the company relied primarily on the Zapier MCP server. He characterized Zapier MCP servers as client-agnostic, and as the place where Zapier defines custom tools it uses often. His reasoning was that Zapier already connects to Slack, Glean, Drive and Jira, along with thousands of other integrated tools, so "the Zapier MCP gives us one tool that lets us pass through to other services."

Stych placed both pieces within a larger trend he saw in the Cowork plugin and skills architecture. From Zapier's perspective, he said, it was maturing from "connect one app" to "install a workflow," meaning a bundle of config, skills and actions. He added that this direction aligned well with how Zapier, whose business is building integrations, thinks about them.